A janitorial firm's owner opens a school district's long bid packet and flips straight to the work description to start pricing.

The proposal-builder skill in Anthropic's Small Business plugin treats RFPs, RFQs (requests for proposal or quotation) and solicitations as compliance documents before they are pricing documents, since "a perfect price on a non-compliant response loses." It has Claude extract in this order:

1. **Submission mechanics:** deadline, format, page limits, delivery method. If one is missed, nothing else matters.
2. **Mandatory qualifications:** licenses, bonding, insurance limits, certifications, past-performance minimums.
3. **The actual scope of work.**
4. **Evaluation criteria and their weights,** which show what the response should emphasize.
5. **Terms that carry cost:** liquidated damages, retainage, payment timing, warranty length, prevailing wage.

The work description the owner turned to first comes third.